Some customers of a company offering Enterprise Frontier Safeguards (EFS) on Claude Platform may not be eligible for it. Their traffic needs its own workspace, created beforehand, where EFS stays off and Human Review (Anthropic's team reviewing what safety monitoring finds) is on. Using a model that requires 30-day data retention there calls for storage run by Anthropic, which the Claude Console offers as the **Anthropic managed** card.